**Managed Agents event stream: GA yet? Which header, which clouds?**

It isn't generally available. The session event stream in Claude Managed Agents, the channel that lets you follow a running agent session and direct it with events, is a beta feature. Its beta header is `managed-agents-2026-04-01`.

Four platforms offer it, and the status is beta on every one of them: the Claude API, Amazon Bedrock, Claude Platform on AWS, and Claude Models on Google Cloud (Anthropic managed). Choosing a cloud platform over the Claude API therefore doesn't get you a non-beta version of session event streaming.